**Input count dropped after switching away from Sonnet 5**

*Same browser toolset, same defaults, but moving from Claude Sonnet 5 to Claude Sonnet 5.5 shaved a few dozen input tokens. Did something get disabled?*

A drop of that size matches the published overhead figures. Declaring `browser_toolset_20260801`, the browser use tool, with its default members costs about 6,670 input tokens per request on Claude Sonnet 5. On the other supported models, Claude Sonnet 5.5 included, it costs about 6,610. That is a gap of roughly 60 tokens for the member tool definitions and the tool use system prompt. Both figures are approximate, so compare the `usage` in each response for exact counts.